Ben's company hosts code on its own git server. He typed the address of the team's add-on catalog into Claude Code the way he would say it aloud, `gitlab.example.com/your-group/your-marketplace.git`, and the command was rejected even though the repository exists.

The problem is the missing prefix. When you add a Claude Code plugin marketplace, a bare address like that is read as GitHub `owner/repo` shorthand and rejected. Every URL needs `https://` in front of it, or you can use the `git@host:path` form for SSH.

Ben's corrected command in a session is:

```text
/plugin marketplace add https://gitlab.example.com/your-group/your-marketplace.git
```

If he prefers SSH, he writes the same repository in the `git@host:path` form instead. Running `/plugin` afterward and opening the **Marketplaces** tab confirms whether the marketplace was added.